Five conversations decide whether a founder keeps building or returns to the drawing board. Each is with a person from the validated target profile, the description of who experiences the problem, and each person is asked to try a prototype. That prototype contains only the single core interaction the solution depends on, which the founder defines and Claude Code builds. This is the prototype exercise in the Idea stage chapter of Anthropic's Founder's Playbook.